Tomasz maintains a research tool that asks Claude for JSON, strips stray text from the reply and then calls `json.loads`, hoping it parses. For his entity profiles, structured outputs in the Anthropic Python SDK remove that cleanup. The Claude Cookbook knowledge graph guide does it this way, where `EntityProfile` is a Pydantic model with `summary`, `key_facts` and `time_range` fields and `SUMMARIZE_PROMPT` is a prompt template:

```python
SYNTHESIS_MODEL = "claude-sonnet-5-5"

response = client.messages.parse(
    model=SYNTHESIS_MODEL,
    max_tokens=4096,
    messages=[
        {
            "role": "user",
            "content": SUMMARIZE_PROMPT.format(
                name=name, etype=G.nodes[name]["type"], excerpts=excerpts, relations=relations
            ),
        }
    ],
    output_format=EntityProfile,
)
return response.parsed_output
```

The schema goes in `output_format`, and `response.parsed_output` hands back a typed `EntityProfile`, so Tomasz can read `profile.summary` or `profile.time_range.start` directly. Here `G` is the guide's NetworkX graph, which supplies the entity's type.